# Troubleshooting: checking the headers of a cURL call to the Claude API

**Situation.** A hand-written HTTP request to the Claude API does not work, and the JSON body looks correct. Go through the headers in this order.

1. **Authentication.** The API key belongs in a header named `x-api-key`. In cURL that is `-H "x-api-key: $ANTHROPIC_API_KEY"`. Confirm that the variable was exported in the current shell, and that the header is in double quotes so the shell expands it.

2. **API version.** Look for `anthropic-version: 2026-10-21`. The header tells the API which version the request uses, and leaving it out is not an option.

3. **Body type.** `Content-Type` is required as well, set to `application/json`.

4. **Beta features.** If the body uses a beta feature, the matching ID must be in `anthropic-beta`. Take refusal fallbacks on `claude-fable-5-2`, where the API re-runs a declined request on another model. The array form, `"fallbacks": [{"model": "claude-opus-4-8"}]`, accepts `server-side-fallback-2026-06-01` or `server-side-fallback-2026-07-01`. The scalar form `fallbacks: "default"` needs the `2026-07-01` ID. Any other `server-side-fallback-*` value returns a 400.

A request that passes all four checks:

```bash
curl -s https://api.anthropic.com/v1/messages \
  -H "Content-Type: application/json" \
  -H "x-api-key: $ANTHROPIC_API_KEY" \
  -H "anthropic-version: 2026-10-21" \
  -H "anthropic-beta: server-side-fallback-2026-07-01" \
  -d '{
    "model": "claude-fable-5-2",
    "max_tokens": 16000,
    "fallbacks": [{"model": "claude-opus-4-8"}],
    "messages": [{"role": "user", "content": "Hello"}]
  }'
```

One last check concerns the key's scope. When the key covers the whole organization, this Messages request also needs `anthropic-workspace-id` with a `wrkspc_...` workspace ID. On an Admin API request the check is reversed: the header is refused there, so remove it.